**The values `2026-10-21` and `managed-agents-2026-04-01` in a Bedrock memory delete**

The example call that deletes a memory through the Claude API on Amazon Bedrock includes the values `2026-10-21` and `managed-agents-2026-04-01`. The first goes in `anthropic-version`, a header typed as a string. The second goes in `anthropic-beta`, a header typed as an array of `AnthropicBeta` values. On the wire they look like this:

```
anthropic-version: 2026-10-21
anthropic-beta: managed-agents-2026-04-01
```

Each of these headers is marked optional on the beta Delete a Memory endpoint.